**No errors in our logs, but I suspect Claude is losing its reasoning from earlier turns. Can that happen silently?**

Yes. With preserved thinking on the Claude API, earlier reasoning can be lost without an error in five ways:

1. `prefix_mismatch_behavior` set to `"drop_block"`, which drops invalid thinking blocks
2. A batch item
3. A switch to another model
4. A move to another account
5. Code that doesn't send thinking back

Send the beta header `thinking-binding-controls-2026-08-01`, and the first four each leave an entry in `input_transformations` that you can look for. The fifth leaves no entry even with the header. To catch it, inspect your outgoing requests and confirm that they contain `thinking` blocks.